Halfway through a workshop session, a product manager's Minecraft bot stops doing anything. She has spent twenty minutes tuning her agent's prompt and wants help that won't overwrite that work.

She is playing Agent Battle, a 45-minute workshop on Claude Managed Agents in which a cloud-run agent drives a local Minecraft bot to collect diamonds. Its GitHub repository, anthropics/cwc-workshops, includes a command for this case: `/cwc-fix`, defined in `agent-battle/.claude/commands/cwc-fix.md`. Its description reads "Figure out why the Agent Battle stack isn't working and fix it".

The command tells Claude that something broke mid-session and that it should diagnose and fix the infrastructure without touching the participant's `AGENT` config. Repairs are aimed at the server, bot and relay connection, and the agent settings she edited stay as she left them.